**Sealed Safety Data storage: what is it, what goes in it?**

It's one of two storage settings on a workspace that uses Enterprise Frontier Safeguards (EFS, in beta) on Claude Platform on AWS. The setting decides where Anthropic sends Sealed Safety Data, which consists of prompts, responses and model reasoning. Anthropic encrypts this data in its own format, so your team can't read it, including when it sits in a bucket you own. Content for your team to read goes through the other setting, **Safety Case and Transcript storage**.

Selecting a bucket doesn't redirect the data instantly. Until the selection takes effect, Sealed Safety Data might go to Anthropic-managed storage. Neither a new workspace nor a Legacy Zero Data Retention (ZDR) arrangement is an exception.